**Q: Will Anthropic's SDK converters take anything an MCP server sends back, or should I screen values first?**

They won't take everything. The Anthropic SDK's client-side MCP helpers, which turn Model Context Protocol (MCP) types into Claude API types, fail when a value isn't supported by the Claude API. Three kinds of values can trigger this:

- unsupported content types
- unsupported MIME types
- resource links

Resource links have a remedy: resolve them with your MCP client first, and pass the resolved result to the conversion function.

For the other cases, handle the failure. It arrives as `UnsupportedMCPValueError`, or as `UnsupportedValueError` in Go and `AnthropicInvalidDataException` in Java and C#. Go returns it as an error, and the other languages throw it.